Last week Dmitri's team moved its repository to a new organization. Since then, the keyless sign-in for their Claude Security Plugin GitHub Action scans has failed, though nobody touched the workflow.

The OIDC subject is worth checking first. This is the identity string that federation and the cloud providers need, and the plugin's CI guide, which assumes GitHub's default subject template, gives it two forms:

- `repo:<owner>@<owner-id>/<repo>@<repo-id>`
- `repo:<owner>/<repo>`, for an older repository without immutable subject claims

A rename or a transfer can change the form, and the wrong form fails the sign-in. Dmitri prints the current subject and compares it with the value in his sign-in configuration:

```bash
gh api repos/OWNER/REPO/actions/oidc/customization/sub --jq .sub_claim_prefix
```

If the two differ, the configuration needs the printed value.